`budget` on a Claude Managed Agents session is a spending cap that the platform itself enforces. Its amount is given in cents: "500" means $5. Ahead of every model request, the platform checks whether consumed list cost has reached the cap and pauses the thread if so, and the session goes idle with `stop_reason: budget_reached`. Since the gate runs before each request, setting a budget is the right way to limit spend, rather than polling usage and sending `user.interrupt` from client code.